**`CLAUDE_CODE_SEND_FEEDBACK` (removed)**

`CLAUDE_CODE_SEND_FEEDBACK` was a Claude Code environment variable that controlled Claude-drafted feedback. It was removed on December 7, 2026. The removal covered both parts at once: the variable was taken out of Claude Code together with the Claude-drafted feedback feature that it governed, so neither is a current way to configure Claude Code.